A solo founder paying for API credit out of pocket wants to try agents that start other agents. She worries that one click could launch dozens of them and run all night.

The Claude Cookbook recipe "Multi-agent teams under latency pressure and budgets" (Python) keeps runs bounded. Each run is one lead agent plus up to four helpers running concurrently:

```python
MAX_HELPERS = 4  # cap on concurrently running helpers (a cost guard, not part of the mechanism)
```

The cap exists to limit cost and is separate from the shared clock that the recipe teaches. API calls are capped as well, at fifteen per helper and forty for the lead. Running the notebook top to bottom is one short team run on `claude-fable-5-1` at effort `xhigh`, taking about a minute. A latency budget shown on the clock line, such as `[elapsed 252s / 600s]`, is not one of these limits, because the code never enforces it.